**Q: Hobby project here. My little MCP server accepts connections from anywhere on the internet, with no IP filtering. Is there some step where I register or allow Anthropic's addresses first?**

There's nothing to change for Anthropic's outbound IP addresses in that setup. Those addresses are the sources from which Anthropic services, such as MCP connectors, connect to your systems. They matter only when a firewall or IP allowlist limits those connections, and yours doesn't.

Should you add such filtering later, allow `160.79.104.0/21` and `153.61.208.0/20`, and don't make them your only access control, because all Anthropic customers share them. Connections from your network to the Claude API, Claude Console or claude.ai are a separate matter, governed by Anthropic's inbound addresses.